**What turns Claude into a coding agent**

Access to files, a shell to execute commands in, gating of permissions, loading of memory, and a loop that links one action to the next all come from Claude Code. Claude is the language model that runs within it. Tools, context management, and an execution environment of this kind make a language model a capable coding agent, and together they are called an agentic harness. In that pairing, the word "harness" refers to Claude Code.